In the report template of the initiating-coverage skill, from the equity-research plugin in Anthropic's anthropics/financial-services repository, Page 1 carries the heading "INVESTMENT UPDATE (MOST IMPORTANT PAGE)". The template states that this page is not a traditional executive summary. It describes the page as an "Investment Update" or "Company Update" that follows a specific institutional format used by professional equity research firms.